**Q: First time running Binder Gauntlet, and one of the structure predictors dies on launch. Where do I look?**

Start with three suspects from the troubleshooting table of Binder Gauntlet, the miniprotein binder design skill in anthropics/life-sciences. When a generator or predictor crashes on start, or Claude cannot find it, the tool may not be on the path, its weights may be missing, or an expected scratch-directory or environment variable may be unset.

The fix goes in `TOOLS.md`, the file that tells Claude how to call each tool on your machine. Put the exact working command and any environment variables there. Then have the setup tool check run each tool's smallest example before the real session. The guide notes that Claude can usually work around failures that reach a log, but cannot work around silent ones.